**File metadata and chat messages endpoints: Purview labels**

The file metadata endpoint and the chat messages endpoint of the Compliance API can return Microsoft Purview sensitivity labels for files in chats. They do so in addition to upload events in the Activity Feed, which can include a label's ID. Anthropic described this on Dec 9, 2026 as part of a beta open to eligible Claude Enterprise organizations.